# Uplift versus cross-stack rewrite in the Modernization Brief

Anthropic's code-modernization plugin writes its phased plan, the Modernization Brief, with the modernize-brief command. The plan differs according to the kind of move. The goal recorded in `INTENT.md` decides which kind applies, and the assessment's pattern decides when that file does not exist. A third kind, `reimagine`, is a greenfield rebuild on a new architecture.

| | Uplift | Cross-stack rewrite |
|---|---|---|
| Goal | A newer version of the same technology | A rewrite in another technology |
| Build command | `uplift`, a same-stack version bump | `transform`, a cross-stack module rewrite |
| `BUSINESS_RULES.md` | Can wait, because the code is kept | Required reading |
| `DELTA_CATALOG.md` | Required | Not named as required |
| Order of the 3–6 phases | Build-graph leaf-first: libraries before the apps that use them | Strangler fig: lowest risk and fewest dependencies first |
| Behavior Contract | With no rules file, `analysis/$system/BASELINE.md` and the result files it points to | The P0 rules from `BUSINESS_RULES.md` |

Both kinds start from `ASSESSMENT.md`, `topology.json` and the neighboring `.mmd` files, and a missing required file among these stops the command.

An uplift needs the delta catalog because version deltas decide its phase order, above all whether the existing tests can run on the target runtime. A missing catalog has to be produced first, and the brief is never written before it exists.

P0 rules are those the system's core purpose depends on, or that are costly if wrong. They must be proven equivalent before any phase ships, and they become the regression suite. In an uplift without a rules file, the new version must reproduce the baseline instead.